**Q: Once I have a participant object in the Zoom Video SDK on Windows, how do I reach that person's video?**

Use the two per-user objects at Level 4 of the SDK's singleton tree, as described in the "SDK Architecture Pattern" guide of the partner-built Zoom plugin (anthropics/knowledge-work-plugins). Given an `IZoomVideoSDKUser*` named `user`, `GetVideoCanvas()` returns an `IZoomVideoSDKCanvas` and `GetVideoPipe()` returns an `IZoomVideoSDKRawDataPipe`.

```cpp
IZoomVideoSDKCanvas* canvas = user->GetVideoCanvas();
IZoomVideoSDKRawDataPipe* pipe = user->GetVideoPipe();
```

The guide's examples call `subscribeWithView(hwnd, aspect, resolution)` on the canvas to subscribe to the video, and read `getVideoStatus().isOn` from the pipe to check whether video is on. Note the capital G in both getter names, unlike `getVideoHelper()` or `getSessionInfo()`.